**A command that prints too much, a path that leads nowhere**

If a shell command in Claude's sandbox produces more output than the maximum size allows, the Claude API code execution tool reports it from the Bash sub-tool with the error code `output_file_too_large`. A different problem arises on the file side: an attempt to edit or view, say, a `config.json` that isn't in the container. The text editor sub-tool answers that one with `file_not_found`, a code that covers view and edit operations.